When turns in a Claude Code self-hosted environment (public beta, Team and Enterprise plans) stop because of an API error, the runner, which executes those cloud sessions on your machines, tallies them by kind. Examples of the kinds are `tls_untrusted_ca`, `claude_code_version_too_old`, `429` and `5xx`, each given as a value of the `error_kind` label. On Claude Code v2.1.341 or later, Prometheus can read this tally from `claude_code_self_hosted_runner_turn_api_errors_total`.